**Will my first message still count by the time Claude builds the workbook?**

*My assumption is that chat models forget early instructions in long sessions. If Claude quizzes me for a while before making anything, won't my original requirements be lost?*

That assumption doesn't fit Claude Opus 5.5 in this kind of learning session. The model follows instructions precisely through the whole sequence: the diagnostic conversation where it asks questions to find your misconception, the construction of the three artifacts (the interactive lesson, the workbook and the concept map), and any follow-up requests. Requirements stated at the start carry through. If your opening prompt asks for an explanation that you could redo with different numbers on your own, that standard still applies when Opus 5.5 writes the lesson and when you ask for more afterward.